Anthropic's guide "The AI investment firm" lays out its new operating model seat by seat, where a seat is a team or function at the firm. Ten seats appear in three groups. The front office holds research and diligence, quantitative research, portfolio management and deals, and trading and execution. The middle office holds risk management, compliance and legal, and operations. The back office holds fund finance and treasury, investor relations, and engineering, data, and security.